Claude Fable 5.2 at `low` effort solved 94.6% of 463 problems in Anthropic's SWE-bench Pro subset, at $0.39 per solved task. Claude Fable 5.1 at its default `high` effort, counted over the same problems, solved 92.4% at $1.17. The newer model at `low` thus solved more tasks for about a third of the cost. The 463 problems are those whose reference solutions also pass with no network access.